**Who do I talk to about trying the self-hosted version of Managed Agents?**

My manager asked me to evaluate it for code review on our repos, and I don't know where the request goes.

**Answer:** Contact your Anthropic account team. They handle requests for access to self-hosted Claude Managed Agents.

It's worth checking first whether you already have it. If you belong to a Claude Console organization that has been granted access, sign in to the Claude Console at https://platform.claude.com and switch to that organization, then reload the self-hosted documentation page you were viewing. If none of your organizations has access, the account team is your next step.